**Q: I've always read "trusted organization" as "allowlisted, done." We trust a partner's org, and their key works in our `limited` sandbox. Is anything left to do?**

Yes. Trusting an organization in Claude Managed Agents (beta) lets its API keys and access tokens work in your sandboxes, and the main migration steps for `limited` cloud sandboxes leave those keys in place. They still get the same follow-up as keys from the session's organization, the one that runs the session: as a separate job, move their remaining Claude API calls out and remove the keys.

Until then, the agent's tool settings, approvals, and budget don't apply to those calls, and malicious code in the sandbox can send your data to that partner. Calls that trigger the partner's Claude Code routines have to move during the main steps anyway.